**Q: I've been putting off my Cowork global instructions because I assumed I need a thorough document covering every preference up front. Is that right?**

You can drop that assumption. Global instructions, the standing brief that Claude references in every Claude Cowork session, don't need to be complete on day one, and a few sentences are enough for a first pass. The rest shows up as you work. Pay attention to the corrections you find yourself giving repeatedly, such as "share the bottom line up front in your responses" or "don't use Oxford commas". Each repeated correction is a good candidate for the brief, so add it once you notice that you've typed it several times.